**Human Design, the Claude plugin, is only for websites, right? I'm building an iPhone app.**

No, its scope is wider than websites. The Human Design listing in the Claude plugin marketplace states its coverage as "Sites, web apps, desktop, iOS, Android and stores." An iPhone app falls under iOS, so it is within what the listing names. Android and desktop are covered too, along with web apps. As for "stores", the description of the plugin's skill, human-design, spells the term out as online stores. The listing states one aim for the plugin as a whole: interfaces that look made by a person for the product, not generated.